The `model` parameter and `fallbacks` entries (server-side fallback) are the only two places in a Claude API request that can move a structured outputs request to a later model. A request with a schema leaves Claude Mythos Preview or a model numbered 5.5 or lower for a model later than Claude 5.5 only if the developer names that later model in one of them.